**Q: I set `display: "updates"` on Claude Opus 5.5 expecting it to make the model narrate more. It barely does. Which setting turns the frequency up?**

The `display` value decides what text comes back in progress update blocks, the short notes Claude Opus 5.5 writes between tool calls. With `"updates"` and the `thinking-display-updates-2026-08-18` beta, every `thinking` block that has text is such a note. To get more of them, ask in the system prompt, for example:

```text
Before each tool call, write a short note saying what you found and what you will check next.
```

The returned text is a summary of the note, normally a sentence or two. Claude Opus 5.5 can still skip the update before any call, and it writes fewer at higher effort and in long tool chains. An update block can also be empty, in which case you show nothing for it.